# Questions and answers: skills, connectors and file edits in Cowork and Office analytics

These answers concern List User Activity (`GET /v1/organizations/analytics/users`), the Claude API's beta organization analytics endpoint for Claude Enterprise organizations, which needs a `read:analytics` API key.

**Where is skill and connector use counted for Cowork?**
The `cowork_metrics` object has `skills_used_count` and `distinct_skills_used_count`, as well as `connectors_used_count` and `distinct_connectors_used_count`. Plugins get their own pair, `plugins_used_count` and `distinct_plugins_used_count`.

**Do the Office products report the same pairs?**
They report the skill and connector pairs. Under `office_metrics`, which covers Office Agent activity, each of `word`, `powerpoint`, `outlook` and `excel` contains `skills_used_count`, `distinct_skills_used_count`, `connectors_used_count` and `distinct_connectors_used_count`, plus `distinct_session_count` and `message_count`. Those six fields are the whole object in the example response, with no plugin counters among them.

**Which Cowork fields describe file editing?**
`file_edit_count` and `sessions_with_file_edits_count` cover it, together with the per-tool counters `edit_tool_count`, `multi_edit_tool_count`, `notebook_edit_tool_count` and `write_tool_count`.

**What else is in `cowork_metrics`?**
The remaining fields are `action_count`, `artifacts_created_count`, `dispatch_turn_count`, `distinct_session_count` and `message_count`.

**Is there a second place to look for Cowork activity?**
Yes. Activity recorded while a member had Chat and Cowork unified turned on (Cowork's features inside claude.ai chat) is in `chat_cowork_unified_metrics`. The `sessions` part repeats the field names of `cowork_metrics`, so `chat_cowork_unified_metrics.sessions.file_edit_count` exists alongside `cowork_metrics.file_edit_count`. The `chat` part repeats the field names of `chat_metrics`, the claude.ai activity object. The unified object is omitted where the feature is not available, and with a `project_id` filter every count in `sessions` is 0, because sessions are not measured per project.